**Does Claude Tag build up a profile of me that follows me from channel to channel?**

No. Claude Tag memory belongs to the channel, not to you. Each Slack channel, public or private, has its own set of notes, and those notes aren't organized by person. When you save something to a channel's notes, it becomes part of that channel's memory, which anyone in the channel can read and change.

Two other kinds of notes sit alongside channel notes. Workspace notes hold things that apply across the whole workspace; Claude can save them from a public channel and reads them in every channel. In a one-to-one direct message, Claude keeps separate notes for its conversation with you.